# Questions and answers for the person running a Claude pilot

The answers below reflect the Claude adoption roadmap in Anthropic's guide "Claude for the financial industry".

**Why not start with a single enthusiastic team?**
A single team gives only one data point. Anthropic recommends two or three champion teams, meaning the teams that use the pilot, because comparing them shows whether results such as time savings and quality gains can be repeated or came from one team's motivation and skill.

**Who decides what the champion teams work on?**
The teams do. They should surface the use cases that matter to their function rather than receive them from above. A motivated lead who already experiments with AI is likely to surface the real use cases faster.

**How often should the pilot lead talk to these teams?**
Weekly. Pilot teams surface edge cases fast, and check-ins let the lead hear about them while they are fresh and in time to course-correct before a wider rollout.

**How do other teams become involved?**
Demoing wins to adjacent teams is one of the listed pilot-phase actions. Pull from other teams is among the signs to expect, along with measurable time savings and champions building and scheduling custom skills.

**Does each new team start from nothing?**
Not where work overlaps. A skill built for one team can be adapted for another that shares workflows or structure, as a fraud review workflow and an AML (anti-money laundering) check workflow largely do. Anthropic says adding a second team usually goes faster than the first.